**Sending a chart or report so that the model actually receives it**

Say your self-hosted Claude Managed Agents server routes model calls through your own model gateway, and a user message needs to include a chart and a report. Encode the chart as a `base64` source, and send the report as either `base64` or `text`. Linking to them would hand the model nothing but the addresses, because a `url` source in a user message loads only when the server calls the Claude API without a model gateway.